**Q: How do I cut the git clone time at session start on Claude Code self-hosted runners (the Team and Enterprise public beta)?**

It depends on your setup:

- **Skip the clone.** Supply a pre-warmed checkout, a deliberate setup in which the runner starts from an existing checkout instead of cloning afresh. If you already supply one and starts are still slow, confirm that the runner actually uses it.
- **Shorten the clone.** If the runner clones and then exits after one session, lower `CLAUDE_RUNNER_FETCH_DEPTH` from its default of 50 commits so that it fetches less history.
- **Check your hook.** A `checkout` lifecycle hook runs in place of the runner's own clone. If you use one, look at what the hook does instead.